The `message` object inside the `message_start` event of a Claude Messages API stream identifies the response before any content exists. It has an `id`, `"role": "assistant"` and the `model`, such as `claude-opus-5-6`. Its `content` is `[]`, and both `stop_reason` and `stop_sequence` are null. The actual stop reason comes near the end of the stream, in a `message_delta` event whose `usage` counts are cumulative:

```sse
event: message_delta
data: {"type": "message_delta", "delta": {"stop_reason": "end_turn", "stop_sequence":null}, "usage": {"output_tokens": 15}}
```